An endpoint administrator found a long list of Claude Desktop settings and added several to his agency's device profile. After users sign in to Claude for Government, most of those additions appear to do nothing.

This is expected. Once Claude Desktop loads a user's configuration from Claude for Government, it ignores the profile's value for most keys other than the ones that connect the app (`bootstrapUrl`, `disableDeploymentModeChooser`, and `deploymentMode`). That holds even for a key that has no matching setting on the Config page in the Claude for Government portal, so a missing portal setting does not mean the profile is the place for it.

He should add a key to the profile in only two cases: the Claude for Government documentation says to add it, or the Claude Desktop configuration reference labels the key **MDM only**.